**Why transcript messages should not be sorted by time**

Neighboring messages in a Claude Enterprise local session transcript frequently show identical timestamps, which makes time a poor sort key. The reason is that one inference call can yield several messages, and each inherits that call's time. A client should therefore store messages in the sequence it received them from the Compliance API local session messages endpoint. To recognize the same message across reads, use `id`, which does not change as long as the turn is retained. The shared timestamp is the `created_at` field.